The choir's librarian, Benedikt, codes on a Windows PC and wants a small program that asks Claude to draft concert program notes. The install options he sees for the `ant` command-line tool mention macOS, Linux, and something called WSL.

WSL is Windows Subsystem for Linux, and it is a way to set up the CLI on Windows. Inside WSL, Benedikt runs the curl install command and then signs in to the Claude API:

```bash
curl -fsSL https://platform.claude.com/install/ant.sh | sh
ant auth login
```

One condition follows from that choice. Having signed in with the CLI inside WSL, he also needs to run his program inside WSL so that it finds the sign-in. He launches the program from the same WSL environment, and the Claude SDK client, created with no arguments (in Java, with `fromEnv()`), picks up the stored access token.